**Which part of the `"ask"` branch is conditional?**

*In my Claude Managed Agents TypeScript loop I put everything after the approval prompt inside `if (approved)`. A colleague says that's too much.*

Your colleague is right. When an `agent.custom_tool_use` event has `evaluated_permission` set to `"ask"`, the `user.tool_confirmation` goes out whatever the answer is. Only running the tool and reporting its output depend on approval. `approvedByUser` and `callTool` are functions you write:

```typescript
const approved = await approvedByUser(event.name, event.input);
await client.beta.sessions.events.send(session.id, {
  events: [{
    type: "user.tool_confirmation",
    tool_use_id: event.id,
    result: approved ? "allow" : "deny"
  }]
});
if (approved) {
  await client.beta.sessions.events.send(session.id, {
    events: [{
      type: "user.custom_tool_result",
      custom_tool_use_id: event.id,
      content: [{ type: "text", text: await callTool(event.name, event.input) }]
    }]
  });
}
```

An approved call takes two `events.send` calls, and a refused one takes one.